**Feedback as an input to research and model training**

Training AI models, carrying out research, studying how users behave and measuring how effective its Services are all count among the ways Anthropic may use what consumer Claude users report about a conversation. These uses are limited to what applicable laws permit. The input in question is the feedback that people on plans such as Claude Free, Pro and Max submit with the thumbs up/down button, which includes the entire related conversation.